Tomasz maintains an inventory server built on the Model Context Protocol (MCP) and keeps a private list of complaints about how tool calls hand data back to clients. He wants to turn that list into a proposal but has no idea which part of the community would look at it.

The place to bring it is the MCP Core Primitives Working Group. It is a working group whose mission is to coordinate proposals that improve MCP's core primitives, and the MCP roadmap names it under the priority area called Improved Primitives. Because its current attention is on tool results, complaints like Tomasz's match what the group is working on. Proposals are developed in the `modelcontextprotocol/core-primitives-wg` repository on GitHub, so he can start by reading what is already there.